**Core Maintainer (MCP Contributor Ladder)**

Core Maintainers hold final decision-making authority for the technical direction of the Model Context Protocol (MCP), which SEP-2148 (Final process proposal, created 2026-01-15) describes as the highest level of trust in the community. The role is intentionally limited so that the technical vision stays coherent as the project scales. When Core Maintainer bandwidth runs short, the remedy is clearer delegation to Maintainers, Working Group Leads and Interest Group Facilitators. Increasing the number of Core Maintainers is not the intended answer.